**Where is the test page for connector sign-up, and can I open it as another account?**

**Answer:** Start by deploying your changes to the authorization server that your listing uses. Then, in the Claude Console, go to the OAuth app that your live server uses, not your test app. On that app's **Settings** tab, find your connector under **Connectors**.

How you open the page depends on the account you picked for the test. To use the same account that you use in the Console, click **Test sign-in** on the connector's row. For any other account, choose **Copy test link** from the row's menu and open that link as the other account. The test page shows the **Continue with Claude** dialog box, which belongs to the signing in with Claude beta.